The `user.interrupt` event interrupts a Claude Managed Agents session that is currently running. It carries only its `type` field, wrapped in the `events` array of the request body. Over raw HTTP it is posted to the session's events endpoint, the same URL that accepts `user.message` events. Managed Agents is in beta, so the request includes the `anthropic-beta: managed-agents-2026-04-01` header.

```bash
curl -X POST https://api.anthropic.com/v1/sessions/$SESSION_ID/events \
  -H "Content-Type: application/json" \
  -H "x-api-key: $ANTHROPIC_API_KEY" \
  -H "anthropic-version: 2026-10-21" \
  -H "anthropic-beta: managed-agents-2026-04-01" \
  -d '{"events": [{"type": "user.interrupt"}]}'
```